The "Absent is not zero" file in Anthropic's Small Business plugin tabulates "nine instances, nine different connectors, one mistake." Among them, an aging report truncated to the top 10 was read as total receivables of USD 25,907 when the true figure was USD 37,055. A P&L summary that omitted expenses was read as 100% gross margin. Inventory tracking switched off for a variant was read as a product nobody buys. Four older unprocessed payrolls were read as one payroll due, and a processor balance of `available: 0` was read as no money while USD 3,071 was pending.